**Q: I've been building with Claude for a while and default to agents for everything multi-step. When is a fixed sequence of calls the better fit?**

Two conditions point to a workflow, meaning a series of calls to Claude that follows predetermined steps, and either one is enough.

The first is that you can picture the exact flow or steps Claude should go through to solve the problem. The second is that your app's UX constrains users to a set of tasks. A page with a drag and drop box that takes a picture of a metal part and returns a 3D model is a good case: you know what to do once the image arrives. Save agents, where Claude gets a goal and tools, for cases where the task or its parameters are uncertain.